**Switching from the 1-hour to the 5-minute cache mid-conversation**

Changing from the 1-hour prompt cache duration to the 5-minute duration partway through a Claude API conversation does not break the cache. In a conversation cached at 1 hour, a 5-minute request read everything and wrote only its new turn. Anthropic measured this on October 21, 2026, on the Messages API with no tools, using Claude Fable 5.1, Claude Opus 5.5, Claude Sonnet 5.5 and Claude Haiku 5.5.